When a Go application needs a listing of message batches instead of a single batch, the request is GET /v1/messages/batches. In the Anthropic Go SDK (anthropic-sdk-go), the response is wrapped in the generic type `pagination.Page`, whose type parameter is `anthropic.MessageBatch`. The method to call is `client.Messages.Batches.List`, which takes a context and an `anthropic.MessageBatchListParams` value.

```go
// params is an anthropic.MessageBatchListParams
page, err := client.Messages.Batches.List(ctx, params)
// page has type *pagination.Page[anthropic.MessageBatch]
```